**Merge organizations** is the part of the Organization and access page in claude.ai that links a Claude Enterprise organization and a Claude Console organization under a shared parent. It is displayed only if two requirements are met: the organization has a parent organization, and it has a verified domain. It is hidden when the organization is a hybrid deployment, and also when the parent organization is enrolled in Centralized Management.